**Lab exercise: audit a C# agent and apply the findings**

**Goal.** Use Claude Code to check an agent on Claude Managed Agents, then make the fixes in an application written with the C# SDK. Managed Agents is in beta with the header `managed-agents-2026-04-01`.

**Step 1: note your platform.** The four options are the Claude API, Claude Platform on AWS, Amazon Bedrock, and Claude Models on Google Cloud (Anthropic managed). Bedrock users should check what differs first, because certain settings are unavailable or default differently. Google Cloud users should learn how access works through Google Cloud IAM before depending on workspaces to restrict it.

**Step 2: prepare.** Update Claude Code, and set up the `ant` CLI for the workspace that holds the agent.

**Step 3: run the check.**

```text
/claude-api managed-agents-secure
```

Nothing is modified. The agent, its environments, and its vaults are measured against Anthropic's secure deployment guide, and the report gives settings to change, recommended values, and questions that only you can answer.

**Step 4: think about untrusted input.** List the tools and credentials that the agent holds while reading it. On such an agent, no tool that changes records, writes files, or runs commands should have the permission policy `always_allow`.

**Step 5: edit the code.** C#, like Go, spells the fields in PascalCase: `PermissionPolicy`, `AllowedDomains`, `InjectionLocation`, `DefaultConfig.Enabled`, `Networking`, and `Budget`. A classmate working in PHP or Java would write camelCase instead: `permissionPolicy`, `allowedDomains`, `injectionLocation`, and `defaultConfig.enabled`.